Reproducing a failure exactly is possible when faults such as drops, delays, reordering and crashes are injected from a seed into the real production code path, since the same seed yields the same failure. Finding the smallest case that breaks a property is a separate job, handled by running about a thousand pseudorandom action sequences and shrinking each violation to a minimal counterexample. These two checks, deterministic simulation and randomized property testing, are verification layers in Datadog's Temper.